A paraphrase of what a transcript showed is not enough to support a proposed change to a Claude-powered app during eval hill-climbing. The evidence has to be checkable, so each cited trace comes with its relevant lines quoted word for word and with the location of the file. That location names the variant, the case and the rep:

```
<vN>/traces/<case_id>_rep<k>.json
```